**Design note: how the MCP release process is staffed and revised**

SEP-3398 (Release Cycle Updates) was created on 2026-09-17 and accepted on 2026-10-14. It ties the Model Context Protocol (MCP) proposal process, in which each proposal is called a SEP, to a recurring release calendar. This note covers who runs that calendar and how the arrangement itself can change.

**Staffing.** Every specification release gets a pair of release managers, one primary and one secondary. A Maintainer who wants the job self-nominates and needs affirmative votes from more than half of all eligible Core Maintainers (CMs). The CMs then equip the pair with the access their duties call for, covering repositories, release tooling, the review queue and communication channels, and they invite both to every CM meeting.

**Evidence.** The process includes a check on itself. Following the first release run this way, the release managers publish a retrospective with five topics:

1. queue wait times
2. readiness at soft freeze, when review closes
3. SDK beta availability
4. emergency changes
5. manager workload while successive cycles overlap

**Revision.** A substantive change to the release process follows the SEP workflow. SEP-3398 is itself of the Process type, and its rules for that type are specific: CM review of Process and Informational SEPs takes place in the scheduled review window, and they can take effect after acceptance and completion of their implementation requirements. MCP extensions are likewise reviewed on that schedule while retaining their own publication lifecycle. The specification freezes apply to the scope of the specification release under preparation.